At a gym franchise, two managers arrive at a meeting with different counts of active members, each calculated a different way. Hana, who leads the data team, wants everyone to work from one agreed calculation.

Claude Data, the Anthropic product formerly called Claude Dashboards, offers certified queries for this. The feature was in beta as of November 10, 2026. It lets a company create certified definitions of metrics: the data team certifies the queries everyone should use, so people don't end up building or working on dashboards with conflicting data.

Hana's team can certify its query for active members. Charts built on certified metrics carry a "certified" badge, so a manager looking at a membership chart can tell whether it rests on the definition that the data team approved.